Dense, visually rich pages at 60-80% coverage are the layout goal for reports produced by the initiating-coverage skill in Anthropic's financial-services repository. To reach it, Claude is directed to insert a chart every 200-300 words, right after the paragraph on that subject, so that the Company 101 background pages (6-17) hold between 8 and 12 charts. The skill's Task 5 instructions label this rule set the Chart Integration Strategy.